A new strategy analyst at a regional insurer is asked to find out whether any AI vendor has an offering aimed at companies like hers, or whether the finance products on the market only suit investment banks. One answer is Claude for financial services, Anthropic's offering for financial institutions. Its stated audience spans banking, insurance, asset and wealth management, and fintech, so an insurer falls inside it.

Anthropic describes the purpose as helping these institutions improve how they serve clients and markets and how they manage risk. The analyst can note both aims in her briefing, marking them as Anthropic's own description of the product. The tagline Anthropic uses for it is "Your financial competitive edge, from signal to decision."